**If I rename a Remote Control session from the Claude app or claude.ai, does my terminal find out, or do I end up with two different names?**

The name carries over. When you rename a Remote Control session from claude.ai or from the Claude app, Claude Code applies that same name in the CLI. This requires Claude Code v2.1.221 or later, so check your version if the terminal doesn't pick up the change. After naming a session from claude.ai, you can return to it in the CLI with `claude --resume <name>` or, inside an active session, `/resume <name>`.

The desktop app also lets you rename a session. A desktop-app session resumes in the desktop app.